**One admin scope, two Zoom Rooms endpoints**

Two Zoom Rooms endpoints share a single admin-level granular OAuth scope: Get a device profile and Get device information both list the string below, and for Get device information it is the only scope shown, with no `:master` entry.

```text
zoom_rooms:read:device_profile:admin
```

Enumerating a room's devices is handled differently, since List Zoom Room devices uses `zoom_rooms:read:list_devices:admin` or `zoom_rooms:read:list_devices:master`. The listings come from `granular-scopes.md`, which the partner-built Zoom plugin in Anthropic's knowledge-work-plugins GitHub repository includes in its OAuth skill.